# Textbook passage: scope, role, and their intersection

A token minted through Workload Identity Federation (WIF) on Claude Platform is shaped by two settings that live on different objects. The federation rule carries an `oauth_scope`. The service account that the rule targets carries an `organization_role`, which is either `developer` or `admin`.

The role governs which scopes a rule is able to grant. The scope acts as a ceiling, and no minted token rises above it. What the token can do in practice is the intersection of both settings.

Two pairings illustrate the principle:

| Rule `oauth_scope` | Account `organization_role` | Result |
| --- | --- | --- |
| `workspace:developer` | `admin` | Claude API access in the rule's workspace and nowhere else |
| `org:admin` | `admin` | Full Admin API access, apart from a few requests |

In the first row, the account's higher role adds nothing, since the scope caps the token below it. The second row is the pairing required to automate organization members, invites, workspaces, and API keys. A rule granting `org:admin` must target an account with `organization_role=admin`, so an account with the `developer` role cannot back such a rule.

An `org:admin` token still has limits when it manages federation itself. It may create or modify a rule only if that rule is scoped to `workspace:developer` or `workspace:inference`. Rules scoped to `org:admin`, `workspace:manage_tunnels`, or `flagged_messages:read` are out of its reach, so the token cannot create another `org:admin` rule. The limit extends to federation issuers: an issuer that backs a rule with any scope other than those two workspace scopes cannot be updated with this token.